An API error is the outcome when a prompt sent to Claude is missing its `\n\nHuman:` and `\n\nAssistant:` turns in an API that requires them. The API in question is the Text Completions API from Anthropic. Both the reference answer and the generated answer said so in the evaluation recorded in the Claude Cookbook guide "Retrieval augmented generation", which was published on July 2, 2024.